A site reliability engineer asks one question of every guard she depends on: what happens when the guard itself crashes? She asks it about `sec-default`, the built-in Claude Code mod whose `tool.check` hook keeps a person's installed plugins from loosening permission verdicts.

Normally the hook runs the chain of plugins once and, if the verdict may have been rewritten, runs it again with the person's plugins left out. If the hook itself fails, its `.catch` answers from the one run it can read:

- A verdict that no plugin of the person's rewrote stands, including one that they tightened.
- A verdict that they rewrote is refused.
- A run that rejected is refused as well.

Those refusals are given in `sec-default`'s own words, since the rules and hooks were never consulted.